**Does "unlimited" mean free usage on Claude Enterprise?**

*I noticed I can set our Claude Enterprise spend limit to "unlimited." Great, so that switches off usage charges and we only pay for seats, right?*

No. "Unlimited" removes the cap on spending, not the charges. Owners are free to choose that setting, but all consumption is still billed. Claude Enterprise gives you no way to disable billing for usage, because usage-based pricing is a core part of the plan.

In practice, "unlimited" means that particular limit will no longer stop anyone's usage while you keep paying for the tokens consumed, on top of the seat fee. If your aim is lower cost, set an actual spend limit in Organization settings > Usage.